**Q: New admin controls for web fetches and sandbox exclusions in Claude Code 2.1.345?**

There are two, and both are managed settings.

The first is `permissions.webFetchAllowRulesSkipAsk`. With it, Claude fetches the sites that you allow without asking, even if a rule makes it ask about all other sites. A broad ask rule can therefore stay in place while your allowed sites go through with no prompt.

The second is `sandbox.allowManagedExcludedCommandsOnly`. When it is in use, only admins can exclude commands from the Claude Code sandbox, which takes that choice away from anyone who isn't an admin.